Create Deployment (Managed Agents beta) has example calls for the direct Claude API, Claude Platform on AWS and Google Cloud (Anthropic managed). All three send the same JSON body and the headers `anthropic-version: 2026-10-21` and `anthropic-beta: managed-agents-2026-04-01`. They differ only in URL, authentication and workspace identification. The AWS call uses the `anthropic-workspace-id` header, the Google Cloud call places the workspace ID in the URL path, and the direct API call names no workspace.